**How a Claude API request says which environment to retrieve**

To pick out one environment, a request to the Claude API places a single string at the end of the URL path, directly after `/v1/environments/`. In shell examples that string comes from a variable, as in `https://api.anthropic.com/v1/environments/$ENVIRONMENT_ID`. The beta endpoint that receives it is Get Environment, written as `GET /v1/environments/{environment_id}`, and the string is its sole path parameter, named `environment_id`.